The `unit-economics` skill in the private-equity plugin of Anthropic's anthropics/financial-services repository separates two kinds of churn. Logo churn is the percentage of customers lost, and dollar churn is the percentage of revenue lost; the skill notes that dollar churn is often different from logo churn. It also defines expansion rate as upsell plus cross-sell, expressed as a percentage of beginning annual recurring revenue (ARR). All three belong to the skill's retention and expansion metrics.